Nobody on the four-person team behind a car-sharing app reads Korean or Arabic, yet their Claude-powered damage-report summaries go out in both. Their current check is to read the English version and assume the others match.

That assumption leaves most of the product untested, because Claude's performance varies by language. The method that fits is to define success criteria and build evaluations, meaning repeatable tests that measure output quality against those criteria. General evaluation methods apply here, so the team uses them in each language the app supports: English, Korean and Arabic each get measured.

Published zero-shot scores on Global-MMLU, a 42-language extension of the MMLU test set, give useful background. Claude Opus 5.6 reaches 99.0% of its English score in Korean and 99.2% in Arabic. Those figures describe a benchmark, so the team should still test with the languages relevant to its own use case.